Diagnosing the `email_claim` and `groups_claim` settings of a Claude apps gateway means knowing which claims the identity provider actually sends. The gateway can show this without writing PII to its log, because it records only claim names and never their values. Each sign-in and each refresh then lists the names found in the id_token, along with the userinfo claim names whenever `userinfo_fallback` supplied some. This output appears at the `debug` operational log level, so set the following in the gateway's environment:

```bash
CLAUDE_GATEWAY_LOG_LEVEL=debug
```